Web search and web fetch are Claude API tools that let Claude search the web and retrieve page content. Both are server-side tools, meaning that they run on Anthropic's infrastructure and the client executes nothing. The developer's only job is to include the tool definitions in the request. From there Claude handles the queries, the fetching and the processing of results automatically.